A bookkeeper at a landscaping firm has a pile of material: a month-end checklist, notes on the spreadsheet format the owner uses, the firm's rules for pricing seasonal contracts, and a script she reruns every month. She wonders which of these she can hand to Claude.

All four fit a skill, the modular package that extends Claude's capabilities. The skill-creator guide in the plugin-dev plugin (anthropics/claude-plugins-official) lists four things that skills provide:

1. Specialized workflows: multi-step procedures for specific domains, like her checklist.
2. Tool integrations: instructions for working with specific file formats or APIs, like her format notes.
3. Domain expertise: company-specific knowledge, schemas and business logic, like the pricing rules.
4. Bundled resources: scripts, references and assets for complex and repetitive tasks, like her monthly script.